A systems administrator has finished setting up her company in the Enterprise Admin Console, yet Claude Desktop on the Macs, Windows PCs and Linux workstations still behaves as it did under the settings she pushed out earlier.

Those devices have a managed profile. That is a configuration profile on macOS, a registry policy on Windows, or this file on Linux:

```
/etc/claude-desktop/managed-settings.json
```

If the profile sets any key other than app-behavior keys, the device uses the profile's configuration until its user moves the device to the admin console. Configuring the console doesn't switch these devices by itself; the user makes the move by signing in to the organization, which requires Claude Desktop 2.37337.0 or later. The administrator can also prevent the move, or allow it only for her own organization.